**Q: How do I find the scope for controlling which countries people can call in Zoom Phone, and for blocking nuisance numbers company-wide?**

Both jobs map to the classic OAuth scope `phone:write:admin`, as listed in the Zoom plugin's classic scopes reference in `anthropics/knowledge-work-plugins`. The scope is associated with APIs that update outbound calling countries or regions at four levels: account, site, common area and user. It has APIs that update outbound calling exception rules at those same four levels. On the blocking side, it covers "Create a blocked list", "Update a blocked list", adding, updating and deleting an account's inbound block rule, and "Mark a phone number as blocked for all extensions".